Kenji highlights text as he reads. In Claude Code this keeps overwriting the snippet he had on his clipboard, and he wants copying to happen only when he asks for it.

In fullscreen rendering, a research-preview mode of the Claude Code CLI, selected text is copied to the clipboard automatically on mouse release. Kenji can stop that by opening `/config` and toggling Copy on select off.

After that, `Ctrl+Shift+c` copies the selection manually. If his terminal supports the kitty keyboard protocol, as kitty, WezTerm, Ghostty, and iTerm2 do, `Cmd+c` works as well. One side effect matters for someone who highlights constantly: while a selection is active, `Ctrl+c` copies it instead of cancelling, so pressing it with text highlighted will not cancel what is running.